A car dealership's chat widget streams replies, and its dashboard labels each one quick or normal. The analyst wonders whether the label can be trusted when a backup model finishes a reply that the first model declined partway.

On the Claude API, `usage.speed` reports which speed a request ran at, which is how you check fast mode when fallback (retrying a refused request on another model) is in play. Streaming has a limit: `usage.speed` keeps the value from the first event. If a fallback model takes over later in the stream, no field shows that model's speed.

The dashboard should therefore label the streamed value as the starting speed. With server-side fallback, setting `"speed": "standard"` on a named entry makes that model's speed known from the configuration.